**Glossary: Four Multi-Agent Terms**

These definitions follow the chapter on common architecture patterns in Anthropic's guide "Building Effective AI Agents."

**Agentic workflow.** An agentic workflow defines the structure within which agents operate: how they communicate, how they hand off tasks and how they collaborate toward shared objectives. It is predefined and static, in contrast to the dynamic behavior of an individual agent. The guide states that "The two common agent workflow patterns are sequential and hierarchical."

**Parallel workflow.** Independent tasks are distributed across multiple agents at the same time in a parallel workflow, and the results are merged or processed concurrently. The guide says the pattern excels when tasks call for diverse perspectives or specializations, and that concurrent processing enables significant speed improvements.

**Blackboard architecture.** This is one way to implement a collaborative multi-agent system, meaning a system where agents coordinate peer to peer without central control. Its defining feature is a central, shared knowledge repository that acts as collective memory. Every agent can both read from the repository and write to it.

**Event-driven coordination.** Another collaborative implementation treats events as the language that agents have in common. The events are structured updates, and through them agents interpret instructions, share context and coordinate their tasks.